Marta manages the product roadmap for a language school's mobile app. Her wish list for online classes includes sound, cameras, typed messages, recordings and live transcripts, and she asks the Flutter developer which of these the Zoom Video SDK wrapper has a dedicated piece for.

The developer points to the domain helpers, one of the four layers of the Flutter wrapper described in the video-sdk skill of the partner-built Zoom plugin, from Anthropic's knowledge-work-plugins repository. Eight areas are listed: audio, video, chat, share, recording, live transcription, phone and subsession.

Each of Marta's five items matches one of them: audio, video, chat, recording and live transcription. Share, phone and subsession remain for later planning. Because the wrapper's APIs are helper-centric, the developer would build each feature by resolving the relevant helper, invoking an async method on it, and processing the event callback.